**Triggering Claude Code work by time, API call or GitHub event**

A developer may want Claude Code to do work without submitting each task by hand. Perhaps it should happen at scheduled times, when another system makes an API call, or when a GitHub event occurs. All three triggers belong to one feature, cloud scheduled tasks. They are a next step after ordinary Claude Code cloud sessions, in which a person submits a task from the browser, the Claude mobile app, the Desktop app, or the terminal.